New York City records on agencies, oversight and campaigns can be explored in Claude through a set of named tools. On the agency side there are `akil_agency_rules` and `akil_agency_staffing`, and for campaigns there are `akil_campaign_finance` and `akil_campaign_bundlers`. The set also takes in `akil_311_complaints`, `akil_audit_history` and `akil_bp_ulurp_recommendations`. Each is listed under the plugin Akil — New York City.